**Q: New to writing Agent Skills. I saw `BigQuery:bigquery_schema` in an example and can't tell what each half means. Can someone break it down?**

That string is a fully qualified reference to an MCP (Model Context Protocol) tool. Here are two such references as they would appear in a Skill's instructions:

```markdown
Use the BigQuery:bigquery_schema tool to retrieve table schemas.
Use the GitHub:create_issue tool to create issues.
```

The part before the colon names the MCP server, so `BigQuery` and `GitHub` are servers. The part after the colon names a tool within that server: `bigquery_schema` belongs to `BigQuery` and retrieves table schemas, while `create_issue` belongs to `GitHub` and creates issues. Both lines follow the general pattern `ServerName:tool_name`, which is the format to use for your own servers and tools.